Async tools in Claude Managed Agents (beta) let an agent keep working while its tool calls run, but two situations point to a different choice. When all of the agent's tool calls are short, a session without async tools is simpler. When you run your own tool loop, the feature to look at is async tools on the Messages API rather than the Managed Agents version.